Your Anthropic account team handles requests for access to self-hosted Claude Managed Agents, including the download. Contact them when your organization doesn't have access yet. A different route applies to members of a Claude Console organization that already has access: they sign in to the Claude Console at https://platform.claude.com and switch to that organization. Self-hosted Claude Managed Agents is the option in which you host the service and the sandboxes in a cloud account or an on-premise data center.